A data scientist who reaches Claude through Google's Vertex service updated Claude Code, Anthropic's agentic coding tool, to version 2.1.207. He had never chosen a model himself, and a colleague asked him which one his sessions were using after the update.

The answer for that release was Claude Opus 4.8. Claude Code 2.1.207 changed the default on three providers at once: Amazon Bedrock, Vertex and Claude Platform on AWS all began defaulting to Claude Opus 4.8. A teammate on Bedrock or on Claude Platform on AWS who updated to the same version got the same default.

That default belongs to 2.1.207, and later releases moved on from it. Version 2.1.354, for example, changed Opus and Sonnet to 5.6 on Google Cloud's Agent Platform (Vertex) and in most Bedrock regions. He should note his Claude Code version whenever he reports which default applied.